The Compliance API gives security, legal, and compliance teams at Claude Enterprise organizations a way to fetch records for audit and export. What it retrieves:

- activity
- chats
- files
- projects
- session transcripts
- users

The organization gets this data by calling Anthropic's API after the fact. It isn't an inline check performed before inference runs, which is the role of Inference hooks.